**`files-api-2025-04-14` types in older SDK releases**

`files-api-2025-04-14` is the header from the Files API's beta period, and requests that send it still get the beta response shapes. Older Anthropic SDK releases model those shapes in the types of their Files beta namespace. For Python, that means `client.beta.files` in releases before 1.2.0; for TypeScript, releases before 0.122.0. An application that relies on those types should remain on such a release until it has migrated off them.